`scheduler:write` and `scheduler:write:admin` are the Zoom classic OAuth scopes labeled "Manage scheduler" in the Zoom plugin's oauth skill (anthropics/knowledge-work-plugins). Both are associated with the same APIs: Insert schedules, Patch schedules, Delete schedules, Insert availability, Patch availability, Delete availability, Patch scheduled events, Delete scheduled events, Create shares and Single use link. No insert API for scheduled events appears in either list.